`BetaMessageParam` is the counterpart of `MessageParam` for requests that use beta Claude API features in the Anthropic Rust SDK, which is itself in beta. Beta requests use the types in `anthropic::types::beta` and travel through `client.beta()` instead of `client.messages()` directly:

```rust
let question = BetaMessageParam::user("Hello, Claude");
let params = MessageCreateParams::builder()
    .model(Model::ClaudeOpus5_6)
    .max_tokens(1024)
    .messages([question])
    .add_beta(AnthropicBeta::ContextManagement2025_06_27)
    .build();
let message = client.beta().messages().create(params).await?;
```

The beta being used is named with `add_beta()` on the params builder.